To put a PDF or a text file into a Claude message with the beta Anthropic Rust SDK, you can upload it first and then point to it by ID. For text that your program holds in memory, the steps are:

```rust
let upload = Upload::from_bytes("Crabs walk sideways.", "notes.txt").content_type("text/plain");
let file = client.files().upload(upload).await?;
let document = DocumentBlockParam::from_file_id(&file.id);
```

If the content is stored on disk, only the first line changes:

```rust
let upload = Upload::from_path("report.pdf").await?.content_type("application/pdf");
```

Both starting points produce an `Upload`, the value that `client.files().upload()` sends.